**Q: People on my team keep mentioning `apiKeyHelper` for Claude Code. I just exported my gateway key once and it works. Am I doing it wrong?**

You're fine if that key is a fixed string you set one time. In that situation the credential environment variable, such as `ANTHROPIC_AUTH_TOKEN` or `ANTHROPIC_API_KEY`, is all you need.

An `apiKeyHelper` is a command that Claude Code executes to obtain the LLM gateway credential, in place of reading a static environment variable. It's the right choice in three situations: your credential expires on a schedule, you get it from a vault or an SSO command, or your administrator has instructed you to set one up. If none of those describes you, skip it.